**`fx_forward_curve` in `/analyze-fx-carry`**

`fx_forward_curve` is the LSEG tool that the `/analyze-fx-carry` command of the LSEG Financial Analytics Plugin uses to map the full carry curve for a currency pair. Claude is told to call it in two stages, first list and then calculate. The results are presented as a carry profile across tenors from ON (overnight) through 1Y, showing forward points, annualized carry and cumulative carry. Claude is also told to identify the sweet-spot tenor on that curve.